An entry under your service account in a connected service's audit log, produced by a test task in the pilot Slack channel, shows that Claude used the connections you attached. Two listings in admin settings should agree with it. On the workspace's or channel's page, **Claude's access** has a row for the attached bundle, and on the bundle's own page, **Where it applies** names that place. These checks together confirm that a Claude Tag bundle is live.